At a regional payer on a Claude Team plan, reviewers have been asking Hassan, the Organization Owner, for the prior authorization helper the team customized. He has the edited zip file on his desktop and wants to add it for the organization in Claude.ai.

An Organization Owner on a Team or Enterprise plan can upload the Prior Auth Review sample skill at the organization level. Hassan opens his organization's skills and plugins, selects the add button at the top, and uploads the skill zip file. Two things come before that upload. The sample skill should be reviewed thoroughly and edited to fit the organization's workflows. He should also open Organization settings, search for "Skills", click the first result, and make sure the switches for skills and code execution are both turned on.